The Zapier plugin listing in the Claude marketplace gives two different counts for the apps it reaches. Its headline description reads "Automate workflows across 10,000+ apps." Further down the same page, the body text reads "Connect 8,000+ apps to your AI workflow." Both figures are the listing's own claims, so anyone quoting an app count should say which of the two lines it comes from.